A recruiter has a half-finished LinkedIn post that only needs tightening. She is unsure whether such a small edit calls for a particular skill in her team's Claude plugin or whether any of its writing skills would do.

For TechWolf's Content Studio plugin, the answer is `write-linkedin-post`, which writes or develops a LinkedIn post. Its description is emphatic: "Use ALWAYS for LinkedIn content - writing, drafting, developing ideas into drafts, or editing." Editing is on that list, so her small revision belongs here just as a post written from scratch would. The plugin's `brainstorm-linkedin` skill would be the wrong choice, because it generates ideas from external sources and is not for writing or developing drafts.